**The simulator was off after lunch**

Kenji, a QA engineer, closed the device view and went to lunch. He returned to find that the simulated iPad Claude had started was shut down.

On Claude Desktop v19.9903.0 or later, Claude Code Desktop shuts down a simulator it booted after about 60 minutes without use, once Claude is idle in every local session. An iOS Simulator pane showing the device on screen counts as use. If attached devices reach one per 8 GB of the Mac's memory, any but the most recently used can shut down after about 10 unused minutes; a simulator with some iOS services off counts as half. Devices stay running if Device Hub or Apple's Simulator app is running.

The pane is a macOS public beta on Pro, Max, Ultra, Team, and Enterprise plans, excluding HIPAA-configured Enterprise organizations and third-party providers.